A security analyst, Ngozi, is evaluating a setup where engineers steer coding sessions on their own computers from a web page. Her standard question is what an attacker gains by stealing the one key that links the browser to the machine.

In Claude Code Remote Control, where the web interface connects to a Claude Code process on the user's local machine, there is no single key of that kind. The connection relies on multiple credentials. Each is short-lived, narrowly scoped and limited to a specific purpose, and each expires independently of the others. The aim is to limit the blast radius, meaning how much damage follows, if any one credential is compromised. Ngozi can record in her assessment that the link uses several separate, purpose-limited credentials.